One decision on a connector request can answer several members' requests, and every entry it answered carries the same `resolution_id`, an ID starting with `rsln_`. An administrator who wants the members covered by one approval or denial can filter on that shared ID. The filter is `resolution_ids[]`, which accepts at most 100 values, on List Connector Request Requesters (`GET /v1/organizations/connector_requests/{directory_connector_id}/requesters`). This Claude API endpoint is in the beta Connectors API for Claude Enterprise organizations, excluding those with HIPAA readiness enabled.